**How to set up Claude for Small Business**

1. **Choose a plan.** Claude for Small Business is available on every paid Claude plan. For a business with more than one person, Anthropic recommends the Team plan. Anthropic also states that by default it doesn't train on business data on Team and Enterprise plans, and its Trust Center has the full details.

2. **Install it and say "set me up."** Claude Academy has a step-by-step install guide and a list of the workflows.

3. **Connect a tool or two.** The partners behind the integrations describe what their connectors do. According to the Zoho partner statement, an owner using Zoho CRM, Zoho Books, and Zoho Desk can ask a single question and receive an answer drawing on all three, such as which deals are stalling, which invoices are overdue, and which tickets need a reply today. The monday.com statement says its connector puts items such as post-meeting action items on the board with their context, assigns the right owner, and keeps track of progress.

4. **Expect existing access rules to apply.** Software permissions hold after a tool is connected. If an employee has no view of something in Google Drive or Intuit QuickBooks today, Claude will not show it to them.

5. **Review the first drafts.** Each workflow begins in approval mode, which means Claude prepares and stages the work and then waits for your OK.

6. **Decide which workflows run unattended.** Once you are comfortable with a workflow, you can let it run on its own. The setting applies to that workflow alone, and you can reverse it whenever you want.